**The `tool_use` block for a text editor edit**

With the Claude API's text editor tool, a `tool_use` block is how Claude asks for a file edit. It arrives in a Messages API response whose `stop_reason` is `"tool_use"`. The block carries an `id`, the tool name `str_replace_based_edit_tool`, and an `input` object describing the operation. Here `claude-opus-5-6` requests a missing colon be added in `primes.py`:

```json
{
  "type": "tool_use",
  "id": "toolu_01PqRsTuVwXyZAbCdEfGh",
  "name": "str_replace_based_edit_tool",
  "input": {
    "command": "str_replace",
    "path": "primes.py",
    "old_str": "    for num in range(2, limit + 1)",
    "new_str": "    for num in range(2, limit + 1):"
  }
}
```